**Q: I always assumed an MCP session equals one conversation, so it seemed the natural place for my app's state. Why would anyone want sessions gone?**

That assumption is the problem SEP-2567 describes. This Model Context Protocol (MCP) proposal, created on 2026-03-11, argued that after more than a year in the spec, sessions had not converged on one meaning across clients. Some clients scoped a session to each tool call, some to an application launch, and some to a page load, and almost none resumed them. A server author connected to an arbitrary client could not predict how wide a session would be or how long it would last. That made the session unreliable as a container for application state, so SEP-2567 removes it in favor of explicit, server-minted state handles.